**Q: Can a trace show whether my Claude Code hooks blocked a tool call or simply crashed?**

Yes. The `claude_code.hook` span in Claude Code's OpenTelemetry traces (beta) counts outcomes in four attributes:

- `num_success`: hooks that completed successfully
- `num_blocking`: hooks that returned a blocking decision
- `num_non_blocking_error`: hooks that failed without blocking
- `num_cancelled`: hooks cancelled before completion

To see the hook configuration as well, set `OTEL_LOG_TOOL_DETAILS`, which adds `hook_definitions`, the configuration serialized as JSON. Without that variable the attribute is absent. The span itself exists only under detailed beta tracing (`ENABLE_BETA_TRACING_DETAILED=1` together with `BETA_TRACING_ENDPOINT`), a high-volume mode meant for debugging. In interactive CLI sessions, your organization must also be allowlisted for it.